The deploy finished an hour ago, yet Jae's agent keeps checking its status every five minutes. He'd like to cancel that one repeating check without ending the session he built with the TypeScript Agent SDK.

The check was set up with `CronCreate`, the tool that schedules a prompt on a 5-field cron schedule in local time. Its counterpart, `CronDelete`, deletes a scheduled cron job. It takes one required input:

```typescript
type CronDeleteInput = {
  id: string;
};
```

The `id` value is the ID that `CronCreate` returned when the job was scheduled, not the cron expression or the prompt text. If Jae's app records that ID at creation time, it can match each later `CronDelete` call to the job it cancels.